# Design note: splitting a browser agent's token budget into fixed and variable parts

**Setting.** A form-filling agent on the Claude API uses the browser use tool through `browser_toolset_20260801`, plus one custom tool that looks up order records. We want a token budget for each request.

**Fixed part.** With its default members, the browser toolset adds about 6,600 input tokens, which is more than the roughly 4,500 of `computer_toolset_20260801`. Either number covers the member tool definitions along with the tool use system prompt, so our budget has no separate line for that prompt. The tokens follow standard tool use pricing.

Two adjustments apply to the fixed part:

- *Member selection.* Switching on all four optional browser members raises it by about 880 tokens. Switching members off with `configs` reduces it.
- *Other tools.* The browser figure excludes our order lookup tool. Custom tools, and the computer use, bash or text editor tools if we add them later, each bring separate token costs.

**Variable part.** This depends on what the pages send back. Screenshots and zoom images returned in tool results are billed as image input. Text results consume tokens as well: accessibility trees, page text, and console or network entries. None of this is contained in the 6,600.

**Decision.** The published overhead serves for rough planning only, because it is approximate. Whenever the tool list or `configs` changes, we estimate the new request with the token counting endpoint before release. In production we record the response's `usage`, which holds the exact count, and compare it with the estimate.